**Null fields are harmless in JSON, aren't they? My compaction block has two extra ones after a round trip through Python.**

These two get the block rejected. In on-demand compaction (Claude API beta, header `compact-2026-09-04`), the summary comes back as a `compaction` block that must be resent exactly as returned. A plain `model_dump()` in Python adds `citations: null` and `text: null` to it, and the API refuses a block carrying them.

The simplest fix is to use `client.beta.messages`. If you call `client.messages` and serialize blocks yourself, use either of these, where `block` is the returned compaction block:

```python
block.to_dict()
block.model_dump(exclude_none=True)
```

What you resend should match the original: `type`, `content` and `signature`.